**Pipes and process substitution with the `ant` CLI**

A pipe (`cmd | ant ...`) or process substitution (`ant ... < <(cmd)`) is an unreliable way to give a request body to `ant`, Anthropic's CLI for the Claude API. Both connect `ant` to a command that is still running. `ant` checks stdin a single time and waits at most 10 ms. If nothing has arrived by then, it doesn't read stdin at all.

```sh
# avoid both
cmd | ant ...
ant ... < <(cmd)
```

A heredoc, a here-string or `< file` is the dependable choice, since the body is ready at startup.